When a Claude for Legal plugin turns out not to handle a task, Anthropic's QUICKSTART.md names two places to look. One is the plugin's own README, which has a passage headed "What this plugin does not do." The other is a command for finding a better match for the work, which belongs to the `legal-builder-hub` plugin:

```
/legal-builder-hub:related-skills-surfacer
```